An architect at a travel startup, Tomás, is sketching a redesign of the company's assistant. His whiteboard has two complaints on it: "the model sees too many tool descriptions" and "big results pass through the model between steps". He wonders whether one fix covers both.

The Model Context Protocol (MCP) client best practices offer two patterns for scaling a host application, such as an agent, across many servers and tools, and each controls a different thing. Progressive discovery controls *when* tool definitions enter the model's context: the host holds them back and loads them only as needed. Programmatic tool calling controls *how* tools are invoked. Tomás can sort his design work along that line. The timing of definitions belongs under progressive discovery, and the manner of invoking tools belongs under programmatic tool calling.